Up to 4096 characters of guidance can accompany a memory store when it is attached to a Claude Managed Agents deployment in Terraform. The guidance applies per attachment, explains to the agent how the store should be used, and reaches the agent by being rendered into the system prompt's memory section. The Anthropic Terraform provider exposes it as `instructions`, an optional attribute of `resources.memory_store` in the `anthropic_beta_deployment` resource.

```terraform
instructions = "<guidance, at most 4096 characters>"
```